**Q: I'm new to this. Once I've parsed Claude's tagged summary, can I just index into the result and assume my section is there?**

Check first. The Python example in the Claude Cookbook's summarization guide parses an XML-tagged sublease summary with its `parse_sections_regex` helper, which returns a dictionary keyed by tag name. Before reading a section, it confirms that the result is a dictionary and that the expected key is present:

```python
parsed_sections = parse_sections_regex(sublease_summary)
if isinstance(parsed_sections, dict) and "parties involved" in parsed_sections:
    print("Parties involved:")
    for item in parsed_sections["parties involved"]:
        print(f"- {item}")
else:
    print("Error: Parsing failed or 'parties involved' section not found.")
    print("Parsed result:", parsed_sections)
```

When the check fails, the code prints an error message followed by whatever was parsed, which lets you see what came back.